Two chores land on the back-end developer of a podcast-editing service: disconnect studios that cancel, and pull each studio's usage into an internal report. She hoped one secret would cover both.

Linked billing in the Claude Platform OAuth beta asks for a different credential for each. Reading linked customers' usage from a back end takes an Admin API credential. Unlinking through `auth.claude.com` takes the OAuth app's client authentication, for example a client assertion: a JWT for the app's **Expected audience**. This Python call reads the assertion from the file named by `CLIENT_ASSERTION_FILE`:

```python
import os
from pathlib import Path

import httpx2  # comes with the Anthropic SDK

assertion_file = Path(os.environ["CLIENT_ASSERTION_FILE"])

response = httpx2.post(
    "https://auth.claude.com/v1/oauth/revoke",
    json={
        "connection_id": "ocon_01HV9Z",
        "client_id": "clid_01ABcDeFgHiJkLmNoPqRsTuV",
        "client_assertion_type": "urn:ietf:params:oauth:client-assertion-type:jwt-bearer",
        "client_assertion": assertion_file.read_text().strip(),
    },
    timeout=10,
)
```

The `connection_id` identifies the studio's link, and `client_id` identifies the app.